**`egress.closed.hosts[].address` and where its value comes from**

`address`, under `egress.closed.hosts` in `cma-values.yaml`, tells a sandbox pod where the server is. Self-hosted Claude Managed Agents on Kubernetes needs it because `egress.mode: closed` leaves a sandbox with no DNS. After the server is installed, print the IP address of its Service:

```bash
kubectl -n cma-server get svc cma-server -o jsonpath='{.spec.clusterIP}'
```

One exception changes the names. If the server values file sets `earlierNames: true`, the Service is called `cma-onprem`. Use `cma-onprem` in the command above and also in the `name` value of the `closed.hosts` entry.